Gareth manages a bike shop and sets a phone alarm every Friday to remind himself to ask Claude for a news roundup on the brands he stocks. He has even considered leaving his computer on overnight so something could run before he arrives.

Scheduled tasks in Claude Cowork, on paid Claude plans, remove both chores. They are tasks that Claude runs automatically or on demand. To schedule one, Gareth types this in any Cowork task:

```
/schedule
```

He can also click "Scheduled" in the left sidebar, where he can view, create, and manage his scheduled tasks.

Because scheduled tasks run in the cloud, his computer doesn't have to be awake and the Claude desktop app doesn't have to be open for them to run.